A crossword-hint service crashes now and then while logging why a prompt wasn't reused. The Python error appears where the code reads the reason's type, and the object it reads from turns out to exist with nothing inside.

That response is one of the normal results of cache diagnostics on the Claude API, which compares a request with the previous one to explain prompt cache misses. `{"cache_miss_reason": null}` means the comparison was still running at the moment the response was serialized, something that can occur when the response starts very quickly. The result is inconclusive: it shows neither a match nor a change. The service should skip it and look at the next turn instead.

```python
diagnostics = response.diagnostics
if diagnostics is not None and diagnostics.cache_miss_reason is None:
    print("Comparison still pending.")
```